What a shopping agent stores across sessions, and when it looks things up, is tested by four starter cases. The agent must call `recall_memories` first when asked a history question, must never turn catalog text into a remembered fact, must not save a sensitive attribute unless asked, and must save a fact when told "remember this" (`calls_tool: save_memory`). These are the behaviors that `/add-commerce-flow`, in the commerce-builder plugin from anthropics/commerce-agents, lists for the `memory-personalization` flow.